**How much can I trust an offline comparison of two requests when each Claude model gets its own system prompt?**

Treat it as a lead that still needs checking. Diffing a request pair is a way to spot edits that break preserved thinking, where the API verifies that the conversation before a replayed thinking block hasn't changed. With per-model prompts in a routed conversation, the diff can err both ways. It may flag a pair that the API accepts, and it may pass a pair that the API rejects.

A clean diff therefore proves as little as a flagged one. Send the requests to the API and confirm the verdict there. Where one model does check another's blocks, the fix is giving both the same `system` and `tools`.